A backend engineer in a distant time zone slept through last month's call of the Model Context Protocol (MCP) Security Interest Group. His habit has been to message a colleague and ask what was said.

A written record exists. The group posts its meeting notes in GitHub Discussions of the modelcontextprotocol/modelcontextprotocol repository, under the category "Meeting Notes - Security IG". The address is https://github.com/modelcontextprotocol/modelcontextprotocol/discussions/categories/meeting-notes-security-ig. He can open that category and read the notes for the forum call, the monthly 45-minute meeting that handles triage, routing and Working Group proposal scoping. The two venues have different jobs: the `#security-ig` Discord channel carries the call for agenda and the discussion between calls, while the meeting notes go to GitHub Discussions.